**My spreadsheet for Claude Opus 5 has two cost rows, input and output. Which rates am I missing?**

You are missing three prompt caching rates and the batch discount. All Claude Opus 5 prices are per million tokens (MTok):

| Item | Price |
| :-- | :-- |
| Input | $5 |
| Output | $25 |
| 5-minute cache write | $6.25 |
| 1-hour cache write | $10 |
| Cache read | $0.50 |

Writing to the cache costs more than ordinary input, and the 1-hour write is double the base input price, while reading from the cache costs a tenth of it. Requests sent through the Batch API get a 50% discount on input and output, which works out to $2.50 and $12.50 per MTok.